Claude's tool-enabling system prompt is inserted by the Claude API, without the developer writing it, whenever `tools` contains one or more tools. Its tokens are billed on top of the tool definitions and the request's normal input and output tokens. Two things fix its length: the model, and whether `tool_choice` is `auto`/`none` or `any`/`tool`. On Claude Sonnet 5, for example, it is 354 tokens in the first case and 474 in the second. With no `tools` and a tool choice of `none`, it adds 0 tokens.